**Finding a figure after an MCP Inspector load test**

Each question about a finished MCP Inspector load test maps to a field. How many calls ran and succeeded? Read `requests` and `ok`. How many failed? See `toolErrors`, `errors` and `errorRate`, with the wording in `toolErrorMessages` and `errorMessages`. How fast was it? Check `throughput`, `okThroughput` and `elapsedMs`. What was tested? Look at `tool`, `concurrency` and `durationMs`. For timing, `latencyMs` and `errorLatencyMs` each give `min`, `mean`, `p50`, `p90`, `p95`, `p99`, `p999` and `max`. All of these belong to the load test's JSON summary, excerpted here:

```json
{
  "tool": "search",
  "concurrency": 20,
  "durationMs": 30000,
  "requests": 41210,
  "ok": 41187,
  "toolErrors": 0,
  "errors": 23,
  "errorRate": 0.0006
}
```